**Before I trust a cron expression with our month-end report, can I check that the agent, environment and kickoff message actually work together?**

You can, with a manual run. In Claude Managed Agents (beta, header `managed-agents-2026-04-01`), a scheduled deployment bundles an agent, an environment and starting events with a cron schedule. A manual run creates a session from that deployment immediately, so you don't have to wait for the next occurrence. With the Python SDK, which sets the beta header for you:

```python
client.beta.deployments.run(deployment.id)
```

Over raw HTTP the call is `POST /v1/deployments/{deployment_id}/run`. It also works on a paused deployment, so you can keep the schedule suppressed while you test. Manual runs send no `deployment_run.*` webhook events, so check the result in the deployment's run records.